A machine learning engineer has access to several models and must decide which one handles which job in her company's product. Ranking them on a single accuracy score feels too thin, because users also complain about messy, hard-to-use outputs.

Rogo, the finance AI platform, handles this by testing and routing. Head of Product Strib Walker told Anthropic, "We're a model-agnostic business." Rogo runs dedicated testing of each model's performance across core financial workflows and dynamically routes tasks to the systems that perform best for a given job. Its evaluation framework goes beyond measuring raw financial intelligence. Rogo places strong emphasis on artifact creation, the making of outputs such as decks and financial models, because that is central to how financial work is actually consumed. Its internal testing assesses correctness along with the structure, clarity, and usability of generated outputs.